**`--localdns-config` for AKS pools that run Managed Agents sandboxes**

`--localdns-config` passes a LocalDNS configuration file to an AKS node pool. Self-hosted Claude Managed Agents uses it to disable LocalDNS, the per-node DNS proxy that AKS might enable automatically, because sandboxes that reach it don't start in `closed` or `gateway` egress mode. Save Microsoft's LocalDNS template as `localdns.json` with top-level `mode` set to `Disabled`. Give the flag to `az aks nodepool add` for new pools, and cover every pool that can run sandboxes or the egress gateway. Updating an existing pool reimages its nodes: running commands stop, `/workspace` files remain.

```bash
az aks nodepool update --resource-group my-group --cluster-name my-cluster --name mypool \
  --localdns-config ./localdns.json
```